Placed between `.file(...)` and `.build()` on `FileUploadParams.builder()`, the call `.expiresInSeconds(86400L)` gives a Claude Files API upload an expiry 86,400 seconds, or one day, after the upload. The example uses the Claude Java SDK with no beta header, which requires version 2.56.0 or later. The expiry can't be changed afterward, and it is not a guaranteed-deletion control.

```java
import com.anthropic.models.files.FileMetadata;
import com.anthropic.models.files.FileUploadParams;
import java.nio.file.Paths;

FileMetadata temporary = client.files().upload(
    FileUploadParams.builder()
        .file(Paths.get("/path/to/doc.pdf"))
        .expiresInSeconds(86400L)
        .build());
```